**`context-1m-2025-08-07`, `output-128k-2025-02-19` and `token-efficient-tools-2025-02-19`**

These three beta headers are unnecessary on Claude Sonnet 5.6, and which ones to remove depends on the model that the Messages API code used before.

- `context-1m-2025-08-07`: remove it when migrating from Claude Sonnet 4.5, Claude Sonnet 4 or Claude Haiku 4.5.
- `output-128k-2025-02-19`: also remove it when migrating from Claude Sonnet 4.
- `token-efficient-tools-2025-02-19`: also remove it when migrating from Claude Sonnet 4.